A logistics company has Claude operate an old desktop shipping program. The developer sees thousands of input tokens on a request whose instruction is one sentence long, and wants to know where they come from.

The cause is the computer use toolset definition. Computer use follows standard tool use pricing, and declaring `computer_toolset_20260801` with its default members, the tools it includes by default, adds about 4,500 input tokens to a request. The figure is about 4,590 on Claude Sonnet 5 and about 4,520 on the other supported models. That overhead pays for the member tool definitions and for the tool use system prompt, which the Claude API includes automatically when tools are present.

If the shipping workflow has no need for the `zoom` member, the developer can disable it with `configs`, which removes about 410 of those tokens.